Elena, a platform engineer at an insurance software vendor, has been asked to set up checks from both sides of an API, the app that calls it and the service that provides it, and she would rather have the whole flow built than assemble it piece by piece. The Swagger Contract Testing plugin in the Claude marketplace includes the bdct-tester agent, described as an agentic driver for BDCT, short for Bi-Directional Contract Testing. It is meant to be invoked when the user wants to implement a full BDCT flow end-to-end. Part of that work is generating high-coverage consumer Pact tests, the tests for the calling side. Since Elena wants the complete flow, bdct-tester is the agent suited to her request.